**`compact-2026-09-04`: availability of compaction with preserved thinking**

`compact-2026-09-04` is the beta header for compaction with preserved thinking, in which thinking blocks in turns kept after an API-written summary can stay valid. The feature is in beta on the Claude API, Amazon Bedrock, Claude Platform on AWS, Claude Models on Google Cloud (Google managed) and Microsoft Foundry. Its supported models are claude-fable-5-2, claude-mythos-5-2, claude-fable-5-1, claude-mythos-5-1, claude-opus-5-6, claude-opus-5-5, claude-sonnet-5-6, claude-sonnet-5-5 and claude-haiku-5-5.